**Authenticating a workload that checks ZDR eligibility**

A workload that checks which of your customers (end customers) are eligible for zero data retention (ZDR) on Claude Platform needs a credential with at least the developer role. The same minimum role holds for a person working locally, who authenticates through CLI sign-in. The workload's credential is of a different kind: a Workload Identity Federation token, and the scope it must have is `workspace:developer`.